# Smart reports in Claude Enterprise: purpose, availability and access

Smart reports are an analytics feature that shows how an organization uses Claude. They help an organization understand adoption and plan its investment in Claude. They aren't designed for evaluating individual performance or making employment decisions, and they should not be used for either.

## Where the feature is offered

Smart reports are available on Claude Enterprise plans. Three kinds of Enterprise organization are excluded:

- those using customer-managed encryption keys (CMEK)
- those using a HIPAA configuration
- those using a hybrid deployment

A narrower exception applies to Claude Code. For Claude Enterprise organizations that use zero data retention, smart reports are unavailable for Claude Code.

## Who runs reports by default

Without further setup, four kinds of member can create and view smart reports: Primary Owners, Owners, Admins, and people in custom roles with analytics view access. Admins and owners can always run reports.

## Extending access through delegation

A team lead or department head often wants to understand adoption in one part of the company but has no reason to be an admin. Delegated access covers this case. A delegate is a member who may run smart reports only on the groups, departments or cost centers chosen for them. The head of a support department, for example, can be assigned that department and run reports on it while remaining a non-admin.

Two limits define the delegate's position. A whole-organization option is never offered to them, and the only reports they see are the ones they ran themselves or that someone else shared with them.